# How to handle tab calls in a browser use executor

These steps apply when your application handles calls from the browser use tool (`browser_toolset_20260801`) itself on the Claude API. The executor is your code that performs each call against your own browser automation.

**1. Route on `toolset_name` first.** Browser calls arrive as `tool_use` blocks with `"toolset_name": "browser"`. A custom tool or a computer toolset member may use the same name as a browser member, `screenshot` for instance, so `name` alone does not identify the handler. A request holds at most one browser toolset entry, and no other entry may be named `browser`.

**2. Implement the four tab management members.**

| Member | Input | Action |
| --- | --- | --- |
| `new_tab` | none | Open a tab and activate it |
| `list_tabs` | none | Report which tabs exist |
| `switch_tab` | required `tab_id` | Activate that tab |
| `close_tab` | required `tab_id` | Close that tab |

**3. Answer success with a single `browser_state` block.** This content block reports your tab inventory. For these four members it is the whole successful result, with no text and no image beside it. After `switch_tab` moves to `tab-2`, the block could be:

```json
{
  "type": "browser_state",
  "tabs": [
    { "tab_id": "tab-1", "title": "Documentation", "url": "https://example.com/docs" },
    { "tab_id": "tab-2", "title": "Pricing", "url": "https://example.com/pricing", "active": true }
  ]
}
```

**4. Keep a fallback for members you turned off.** Setting `"enabled": false` for a member in the entry's `configs` object removes it from the definition sent to the model. With any supported model, such as `claude-opus-5-5`, that removal is no guarantee that a call naming the member never arrives. Reply to such a call with an error result.